Actual developer workflows are one basis on which Anthropic can improve its models. When an organization voluntarily provides its Claude Code sessions, that material helps strengthen Claude's coding capabilities for every user and moves AI-assisted coding forward as a field. Anthropic receives these sessions through an optional arrangement for eligible organizations named the Development Partner Program, which accounts with a zero data retention agreement cannot join.